**I thought rate-limit headers only showed up on 429s. Do other Compliance API responses have them too?**

Yes. Once your API key authenticates, Compliance API responses report the request budget through three standard headers:

- `anthropic-ratelimit-requests-limit`: the per-minute budget.
- `anthropic-ratelimit-requests-remaining`: what is left in the current window.
- `anthropic-ratelimit-requests-reset`: the RFC 3339 timestamp when the full budget is restored.

A client can therefore ease off as the remaining count drops, before any 429 arrives.

The numbers normally describe the budget shared across the parent organization. Two kinds of request are exceptions: on the Security posture endpoint, and on the remote (cloud) session list called with `order_by=updated_at`, the headers can describe that request's own limit instead.